An engineering manager named Ilse has two requests on her desk. Her support team wants an assistant that anyone in their Slack channel can hand work to and redirect. One developer wants Claude to run his personal backlog against repositories he can reach.

The support team fits Claude Tag, which is Claude in a team's Slack channels, on Team and Enterprise plans. Anyone in a channel can give it work, everyone in the channel sees and steers it, and it uses the connections an admin set up for that channel.

The developer fits a Claude Code project (public beta), one conversation where Claude coordinates tasks as parallel threads. He gives the project its work himself, and it uses his own GitHub access and connectors. A project belongs to one user, so it can't serve as the team's shared assistant.